**As long as my university's rules allow AI, I've met my responsibilities, haven't I?**

Following the rules is only part of it, according to Claude Academy's AI Fluency for Students course. The course calls this area Diligence, one of its 4Ds along with Delegation, Description and Discernment. In a learning context, Diligence means following academic policies while also keeping the ability to explain and stand behind all your work. You must be able to explain and apply everything you submit, even if AI helped. Suppose Claude helped you think through a lab report in a way your policy permits. You still need to be able to explain the reasoning in it and apply it yourself.